An online print shop lets Claude queue jobs by calling a function that takes a paper size and a quantity. Now and then the arguments are invalid and the queue crashes. The developer has heard that Claude's replies can be held to a schema and wonders whether that setting is the cure.

"Structured outputs" names two features on Claude Platform, and this bug calls for the second. JSON outputs, configured through `output_config.format`, set the format of Claude's response and do not apply to tool calls. Strict tool use, turned on with `strict: true` on a tool, guarantees schema validation on tool names and inputs.

Because invalid tool inputs are what break the print queue, the shop should add `strict: true` to the job tool. JSON outputs become relevant if its code also parses Claude's final reply. The two work independently or together in one request.